# Decision guide: working with a service account's workspace membership in Terraform

This guide covers `anthropic_workspace_service_account`, the resource in the Anthropic Terraform provider (public beta) that assigns a service account a role in a workspace. Find the situation that matches yours.

**You want the resource to point at a different workspace.** Expect a replacement. The `workspace_id` argument has no in-place update, so a new value causes the resource to be destroyed and re-created.

**You want the resource to cover a different service account.** The same rule holds for `service_account_id`: a change to it destroys the existing resource and creates a new one.

**You need to pick a role.** Set `workspace_role` to one of its four available values:

- "workspace_admin"
- "workspace_developer"
- "workspace_restricted_developer"
- "workspace_user"

**The membership already exists and Terraform should manage it.** Import it. The import ID is the workspace ID, then a slash, then the service account ID:

```shell
terraform import anthropic_workspace_service_account.example_workspace_service_account '<workspace_id>/<service_account_id>'
```

**You want to remove a membership.** Look first at the read-only `implicit` attribute. A true value marks the implicit default-workspace membership, which every service account has when no explicit membership exists. Implicit memberships cannot be removed, and their role is `workspace_user`, one of the four values listed above.